**Q: Can PR Steward see only the repo that the pull request belongs to?**

Not quite. PR Steward, the agent that works on a team's open GitHub pull requests, starts each session in an Anthropic-hosted environment with the pull request's own repository, and it both reads and writes that repository. Its reach extends in two more ways. A session can fetch public repositories on github.com. GitHub search on github.com can also return results from other github.com repositories that your organization has added for PR Steward. So if your organization added both a frontend and a backend repository, a search from a session on a frontend pull request can return results from the backend repository. This describes Anthropic-hosted sessions; self-hosted environments are covered separately.